Results for a meeting-minutes tool were stitched together from two separate runs, and the analyst doubts them. She is unsure whether one Claude model produced every row, and she wants readers cautioned.

Two `Variant` fields in the hillclimb eval report's `state.json` (schema `hillclimb/v2`) address this. The `model` field is a string or an array of strings holding the distinct `row.model` values for that variant. When more than one value is present, the report displays a "mixed" chip. Her own doubt goes in `suspicious`, shaped `{ note: string }`, which makes the renderer show a WARNING badge with a tooltip:

```json
{
  "id": "v3",
  "suspicious": { "note": "Rows merged from two runs; rerun before comparing." }
}
```

Both fields are optional.